**No service account token in the pod: use AppRole**

A `kubernetes` login to HashiCorp Vault depends on a service account token, and pods of a self-hosted Claude Managed Agents server installed with the server Helm chart don't have one. Such an install logs in with `approle`, which reads its secret ID from a file. The file comes from a Secret in the server's namespace, whose keys are each mounted under `/run/cma-server/extension-files/`. A `secret-id` key thus appears at `/run/cma-server/extension-files/secret-id`, the path to set in `approle.secret_id_file`. The chart learns which Secret to mount from `server.extensionFiles.secretName`.